# Code review: a TypeScript approval callback for the Claude Agent SDK

The `canUseTool` callback answers Claude's requests to use a tool. This submission offers "once", "always" and "no" through `askUser`, a stand-in for the application's prompt UI.

```typescript
canUseTool: async (toolName, input) => {
  const choice = await askUser(`Allow ${toolName}?`, ["once", "always", "no"]);
  if (choice === "no") return { behavior: "deny", message: "User declined" };
  return { behavior: "allow" };
};
```

**"Always" does nothing extra.** To remember the approval, destructure `{ suggestions = [] }` from the third argument, filter those `PermissionUpdate` entries to the `localSettings` destination, and return them in `updatedPermissions`.

**The choice is offered unconditionally.** A request whose options carry `suppressAlwaysAllowRule: true` should not get an always-allow choice. Agent SDK v0.3.268 or later is required for this hint, and it has no counterpart on the Python `context` argument.

**The allow result leaves out `updatedInput`.** Claude Code before v2.1.207 rejected such a result and denied the tool call with a validation error. Returning `{ behavior: "allow", updatedInput: input }` passes the input through unchanged, and the tool executes exactly as Claude requested.

The revised callback addresses all three comments:

```typescript
canUseTool: async (toolName, input, { suggestions = [], suppressAlwaysAllowRule }) => {
  const choices = suppressAlwaysAllowRule
    ? ["once", "no"]
    : ["once", "always", "no"];
  const choice = await askUser(`Allow ${toolName}?`, choices);

  if (choice === "always") {
    const persist = suggestions.filter((s) => s.destination === "localSettings");
    return { behavior: "allow", updatedInput: input, updatedPermissions: persist };
  }
  if (choice === "once") {
    return { behavior: "allow", updatedInput: input };
  }
  return { behavior: "deny", message: "User declined" };
};
```